Tour guides using a walking-tour script builder want to start reading while Claude is still writing. At present the builder's cURL call hands over one finished JSON document, and the developer fakes a typing effect afterward.

Streaming on the Claude Messages API replaces that trick. Adding `"stream": true` to the request body makes the response a stream of Server-Sent Events (SSE), a sequence of `event:` and `data:` lines that carries the text in pieces. Anthropic's cURL streaming example uses `claude-opus-5-6` with `"max_tokens": 64000`, where its non-streaming example uses 16000.

```bash
curl https://api.anthropic.com/v1/messages \
  -H "Content-Type: application/json" \
  -H "x-api-key: $ANTHROPIC_API_KEY" \
  -H "anthropic-version: 2026-10-21" \
  -d '{
    "model": "claude-opus-5-6",
    "max_tokens": 64000,
    "stream": true,
    "messages": [{"role": "user", "content": "Write a walking tour of an old harbor"}]
  }'
```

The app then reads events instead of a single JSON object.